**List User Activity endpoint**

List User Activity is an endpoint in the beta organization analytics API of the Claude API, called as `GET /v1/organizations/analytics/users`. For a given day it returns activity metrics for each user in the organization. Rows are sorted by email address, and results arrive in pages linked by a cursor, an opaque token that one response supplies for the next request. Organizations need a Claude Enterprise plan to use it, and the API key needs the `read:analytics` scope.

```http
GET /v1/organizations/analytics/users?date=2026-03-02
```